**New admin here. Can I roll out a brand-new Claude Desktop setting to the whole fleet first and let the older installs catch up later?**

Do it in the other order: update Claude Desktop on a device before you add a managed configuration key that the device's version doesn't recognize. An earlier version handles an unrecognized key differently on each platform.

On Windows and Linux, depending on what else the machine policy (`HKLM`) or `/etc/claude-desktop/managed-settings.json` holds, the key can turn off settings from the in-app configuration window, the Enterprise Admin Console, or a bootstrap server, including the connection. On macOS, the app doesn't see the key and keeps its settings, though the profile still changes behaviors on the device.